**Async tools: Claude requested three calls, and one is slow. What goes in the results message for the slow one?**

A running result goes there. In the Claude API, when Claude requests multiple tools in one response, you send the results back together in a single `user` message. With async tools, the slow call still has an entry in that message, but the entry is a running result instead of the finished outcome. The actual outcome follows in a later message.

In your case, the first `user` message carries the two finished results plus a running result for the slow call. The slow call's outcome is then delivered afterward, in a message of its own later in the conversation.